`*_deleted` activities in the Claude Compliance API Activity Feed are not a complete list of removed content. Deletions carried out by an organization's retention policy leave no `claude_chat_deleted`, `claude_project_deleted` or `claude_published_artifact_deleted` record, so the lack of one does not show that a chat, project or published artifact survives. What the feed does capture is an admin editing the policy: that appears in `claude_organization_settings_updated` as an update to `data_retention_periods`.